**When an agent starts doing more than it was built for**

An operations manager at a publishing house set up an agent in Claude Enterprise to tidy manuscript files. Months later he suspects that it has taken on other jobs. He has been skimming its work by hand on Fridays to see whether it still does what he intended.

The WithWings integration with the Claude Compliance API is designed for this check. It assesses whether each AI agent's actions stay aligned with the agent's original purpose, and it detects drift, a gap between intent and behavior. WithWings also discovers the agents and sessions in a Claude Enterprise environment and maps their identities, permissions, and integrations.

To use it, he asks the Primary Owner to enable the Compliance API under Organization settings > API, since only that role can. Once an access key exists, the WithWings setup guide explains the connection.